**Expected the whole session object in `session.updated` from Claude Managed Agents, got only a field or two. Truncated?**

Nothing was cut off. The payload of `session.updated` is partial by design: it contains only the fields that the session update changed. The event is emitted when an update changed at least one field.

Read a missing field as "not changed by this update", and merge the fields that are present into whatever state you keep. An explicit null carries different information from absence. When an update removes the session's budget, the event carries `budget: null`. A merge routine that skips null values would miss the removal and keep showing the old cap.